# Briefing: Questions About the Zoom Plugin's Video SDK Variable Reference

**What is it?** It is a file in the video-sdk skill of the Zoom plugin, a Claude plugin that helps plan, build and debug Zoom integrations. Its title is "Zoom Video SDK Environment Variables".

**Where is it kept?** The GitHub repository is `anthropics/knowledge-work-plugins`, and the path is `partner-built/zoom-plugin/skills/video-sdk/references/environment-variables.md`.

**What does it cover?** Its main table lists six standard `.env` keys for Zoom Video SDK apps. Every row states whether the key is required, what the key is used for, and where a developer finds its value. After the table come a list of runtime-only values and a few notes.

**Is the Video SDK token one of those six keys?** No. `VIDEO_SDK_TOKEN` / `VIDEO_SDK_JWT` appear apart from the table, as runtime-only values. The reference describes them as short-lived and generated server-side. What the table does include is `VIDEO_SDK_TOKEN_ENDPOINT`, a required key holding the URL from which clients fetch such a token. Developers take that URL from their backend deployment config.

**Are there versions for particular platforms?** Yes. The notes at the end of the file point to separate environment variable references for Android, iOS, macOS and Unity, described as platform-specific variants.